**What to send after a paused compaction**

*I set `pause_after_compaction` and got a `compaction` block. What should the message list look like now, and where is my actual answer?*

The answer comes from a second request. With the Claude API's threshold compaction (beta), the `compaction` block holds the summary of older context. Put it first, as an assistant message, followed by `preserved_messages`: the last three messages (`messages[-3:]`, meaning the previous exchange plus the current user message) with thinking blocks removed. In Python:

```python
messages_after_compaction = [
    {"role": "assistant", "content": [compaction_block]}
] + preserved_messages
messages.clear()
messages.extend(messages_after_compaction)

response = client.beta.messages.create(
    betas=["compact-2026-01-12"],
    model="claude-opus-5-6",
    max_tokens=16000,
    messages=messages,
    context_management={"edits": [{"type": "compact_20260112"}]},
)
```

Rebuild the list only when the block's `content` is not `None`. The follow-up still carries the edit. With async tools, first check that no call needs the original messages.